A sales director on the road wants to ask Claude, from the Claude mobile app, to open a file on the computer in her office. Before she counts on it, she asks the company's administrator whether the organization permits that.

The administrator checks the Compliance API's effective organization settings with `GET /v1/compliance/organizations/{organization_id}/settings` and looks for `computer_access_enabled`. This Boolean matches the admin setting "Computer access". It reports whether members can let Claude access their computer's files, apps and browser from scheduled tasks, Claude on the web or the Claude mobile apps.

A developer on the same team might ask something that sounds alike: can he continue a Claude Code session running on his computer from claude.ai or the mobile app? That is Claude Code Remote Control, reported separately by `claude_code_remote_control_enabled`. Limits from a member's role appear in neither value.